# Timeline: one user's video in the Zoom plugin's Raw Video Capture example

The Raw Video Capture example for the Zoom Video SDK on Windows, part of the partner-built Zoom plugin in Anthropic's knowledge-work-plugins repository, records each user separately. Its `MyDelegate` class, an `IZoomVideoSDKDelegate`, keeps two maps keyed by user: `m_captures` for the `RawVideoCapture` objects that write frames and `m_pipes` for the raw data pipes.

**The user's video turns on.** `onUserVideoStatusChanged` reads `user->GetVideoPipe()->getVideoStatus()`. If `status.isOn` is true and the user has no entry in `m_captures`, it calls `StartCapture`.

**Capture is set up.** `StartCapture` builds the file name `video_<username>.yuv`, creates a capture object for it, fetches the `IZoomVideoSDKRawDataPipe` from `user->GetVideoPipe()` and subscribes:

```cpp
ZoomVideoSDKErrors err = pipe->subscribe(
    ZoomVideoSDKResolution_720P,
    capture
);
```

Only a result of `ZoomVideoSDKErrors_Success` puts the pipe into `m_pipes`. Any other result deletes the capture object and erases it from `m_captures`.

**Raw data changes state.** The capture object's `onRawDataStatusChanged` callback receives a `RawDataStatus`. It prints "Raw data started" for `RawData_On` and "Raw data stopped" for anything else.

**The video turns off.** `onUserVideoStatusChanged` now finds `status.isOn` false and calls `StopCapture`, which unsubscribes first, deletes the capture object second and then erases both map entries:

```cpp
pipeIt->second->unSubscribe(captureIt->second);
delete captureIt->second;

m_pipes.erase(pipeIt);
m_captures.erase(captureIt);
```

**The user leaves.** `onUserLeave` runs `StopCapture` for every departing user.

**The delegate is destroyed.** The `MyDelegate` destructor deletes whatever captures are still in the map.